**`draining` has no timer**

`draining` is set on a customer-owned Amazon S3 bucket as soon as the last Claude workspace using it has been detached. This status belongs to Enterprise Frontier Safeguards (EFS, beta) storage in the Admin API, and it never clears on its own. Exactly two actions move the bucket out of it. You can attach the bucket to a workspace again, or you can delete its External Storage, the record of the bucket that Anthropic keeps.